The sports desk at a regional news site generates match recaps with an older Claude model on the Claude API and wants a cheaper setup. The editor proposes trying several newer models first and then deciding what "good enough" means by glancing at the old setup's average score.

An eval-driven cost search sets that threshold before any candidate runs. The threshold is called the quality floor: the score that each combination of model tier and effort level must clear. The team pre-registers it before round 1 and writes the rationale beside it. One suitable choice is the baseline's best repeat, meaning the highest score among repeated eval runs of the current model and prompt. The floor is never the baseline mean read after the fact. The desk therefore runs its baseline repeats, records the floor and the reason for it, and only then tests cheaper candidates.